A job-posting generator runs on the Claude API, and its developer builds a cost estimate with two shortcuts. First, turning effort up on a given model costs more. Second, any setting of a smaller model costs less than any setting of a bigger one.

Only the first shortcut is supported. In a model × effort grid, where each row is a Claude model tier and each column is an effort notch, cost rises with effort within a row. That held in every row of both measured programs studied.

The second shortcut is unsafe, because measured cost bands across different tiers can overlap. A stronger model tends to spend fewer tokens on the same task, so its low-effort cell can undercut a cell from a weaker tier. She can order cells inside a row by effort, but comparisons between rows need measured costs from her own eval.